In Claude Cowork, the agent runs from a plugin cache directory, so a relative path resolved from its current working directory points there and not to the folder the user chose. For that reason Claude is told to look for `.claude/brand-voice-guidelines.md` within the user's working folder and never by such a relative path. The rule appears in `/brand-voice:enforce-voice`, the command in Tribe AI's Brand Voice plugin that applies brand guidelines to content.